**Q: I've heard private-markets teams use Claude both for learning a new investment and for following the portfolio. True?**

True, according to Anthropic's guide "The AI investment firm." It says private-markets teams ask Claude to get them up to speed on a new investment and to track portfolio performance. The guide mentions both requests under the use case of researching the team's archives. There, Claude Enterprise connects to internal document search, vendor data and the research management system and gives answers citing multiple sources, and connectors that each person signs in to follow that person's existing permissions.